**Falling back without knowing whether a server supports tasks**

Under the Model Context Protocol (MCP) tasks design of 2025-10-20, a client did not negotiate capabilities or detect versions to learn about task support. It got its result either way by listening for two outcomes simultaneously: the ordinary response to its request, or a `notifications/tasks/created` message after which it would poll. The first to finish supplied the result. SEP-1686 described this as a race between the original response and task-based retrieval. That proposal is preserved for history, so present-day behavior should be checked against the current MCP specification.